Suppose an organization has several webhook endpoints and only one holds a value encrypted with the default workspace's customer-managed encryption key. If Anthropic loses use of that key, this one endpoint stops receiving events of every type, and getting or deleting it fails. Listing fails for the whole set, because one dependent endpoint is sufficient to break list requests. Creating, updating, and replacing signing secrets usually fail across all endpoints as well. That is how Claude API organization webhooks, in beta, behave during a key outage.